**How to look over Natoma's data and user tools and add the plugin to Claude**

These steps are for a team that wants to know which database, user and group tools the Natoma plugin lists before installing it.

1. **Open the listing.** Natoma's page in the Claude marketplace is claude.com/marketplace/plugins/natoma. The line under its name is "Access all your internal tools, enterprise apps & data."

2. **Read the stated purpose.** By the listing's own account, Natoma links Claude with internal tools, enterprise apps and data. Claude can then search knowledge and carry out real-world actions from a single interface. Resolving IT tickets, approving PRs (pull requests) and updating CRMs (customer relationship management systems) are the examples it gives.

3. **Check the database and collection tools.** Eight of the names under "Tools" belong here: `list-databases`, `list-collections`, `Collection-schema`, `collection-indexes`, `collection-storage-size`, `find`, `aggregate` and `insert-many`.

4. **Check the user and group tools.** Seven names cover this subject. For users, the listing shows `list_users`, `Get_user`, `find_users_by_attribute` and `get_user_last_location`. For groups, it shows `list_groups`, `get_group` and `list_group_users`.

5. **Install the plugin.** Select the "Add to Claude" link on the listing. It opens in a new tab.